**Q: What can a carrier reseller do with numbers in the Zoom Phone API?**

There are four operations, grouped under the Carrier Reseller tag in the Phone reference (`skills/rest-api/references/phone.md`) of the partner-built Zoom plugin in Anthropic's knowledge-work-plugins repository. Three of them share one path and differ only by HTTP method: GET lists phone numbers, PATCH activates them and POST creates them. Deleting works on one number at a time, with that number placed in the path. The last column below gives each operation ID, the name that Zoom's OpenAPI document assigns to the operation.

```
GET    /phone/carrier_reseller/numbers           listCRPhoneNumbers
PATCH  /phone/carrier_reseller/numbers           activeCRPhoneNumbers
POST   /phone/carrier_reseller/numbers           createCRPhoneNumbers
DELETE /phone/carrier_reseller/numbers/{number}  deleteCRPhoneNumber
```

The activation ID begins with `active`, not `activate`.